An independent programmer plans to ship a paid text editor with a monospaced typeface included, and he wants to know what must travel with it. JetBrains Mono, his choice, appears in the THIRD_PARTY_NOTICES.md file of Anthropic's anthropics/skills repository under the SIL Open Font License 1.1. Condition 2 of that license lets Original or Modified Versions of the font files be bundled, redistributed and/or sold with any software, provided that each copy contains the copyright notice and the license. He has three ways to include them: as stand-alone text files, as human-readable headers, or in the appropriate machine-readable metadata fields within text or binary files. The metadata route is allowed only as long as the user can easily view those fields.